**A draft that shows up before the deploy result**

Ask an agent to deploy, leave the `deploy` custom tool call open, and request a release note in a `user.message`. The draft can come back as an `agent.message` before the client has sent `user.custom_tool_result`. After the result, the agent can report the deploy's outcome, and the session can finish on `session.status_idle` with `end_turn`. This exercise checks async tools in Claude Managed Agents (beta), the setting that lets an agent work during open calls. The sequence is one valid possibility, and client logic shouldn't assume the reply comes first.